An answer built only on web research is supposed to say so, along with a request to check it against internal documentation before the customer sees it. Likewise, a possible answer that no authoritative internal source confirmed should be presented as unconfirmed. This openness about limitations applies when connected sources yield no results, and it is an instruction to Claude in the customer-research skill that Anthropic publishes in the customer-support plugin.